**Odd one: the environment I made in the Claude Console blocks everything, but the one my script created reaches the internet. Why the mismatch?**

The two paths start from different defaults. In Claude Managed Agents (beta), the Claude Console's environment form opens with **Limited** selected and nothing else allowed. An API create request that leaves out `networking`, the field controlling the sandbox's outbound access, gets `unrestricted` instead. Most likely your script omitted it. Set `networking` explicitly in API requests, as in this Python SDK call:

```python
environment = client.beta.environments.create(
    name="nightly-script",
    config={
        "type": "cloud",
        "networking": {"type": "limited"},
    },
)
```

From there, add the hosts that the agent needs to `allowed_hosts`.